**Q: My Claude tabs in VS Code are getting out of hand. Are there commands for naming them, bundling related ones, or flagging one to revisit?**

The Claude Code VS Code extension covers all three needs from version 2.1.257. Each command acts on the session in the active Claude tab, so switch to the right tab first:

- **Rename Session Tab** gives the session a new name.
- **Add Session Tab to Group** adds it to a session group, either one you pick or one you create.
- **Mark Session as Unread** shows it as unread in the sessions list.

None of the three has a keyboard shortcut. To browse the extension's commands, open the Command Palette (`Cmd+Shift+P` on Mac, `Ctrl+Shift+P` on Windows and Linux) and type "Claude Code".